**Q: If I leave the version out when reading an agent with `anthropic_beta_agent`, I get the newest one, right?**

Yes. In the Anthropic Terraform provider (public beta), the `anthropic_beta_agent` data source reads a Claude Managed Agents agent, and its `version` argument is an optional Number that picks which agent version to read. With `version` omitted, the data source returns the most recent version. To read a particular version, set the number, and note that any value you specify must be at least 1, so 0 is not a valid choice.

```hcl
data "anthropic_beta_agent" "pinned" {
  agent_id = var.agent_id
  version  = 1
}
```